An Anthropic MCP tunnel places only outbound network requirements on the host that runs it. According to the preflight of the mcp-tunnels plugin's `/create-docker-mcp-tunnel` command, the host must be able to reach `api.anthropic.com:443` and the tunnel edge. The edge uses the ranges `198.41.192.0/19` and `2606:4700:a0::/44`, and is contacted on port 7844 over both TCP and UDP. The setup opens no inbound ports.